Even the organization admin at a sheet music cataloging service can't edit the location settings for their workspace. They use Claude Models on Google Cloud (Anthropic managed) and hoped to make US-only model runs the norm with one click.

Nothing is wrong with the account. On this platform, neither workspace geo (where data is stored at rest) nor the workspace's inference geo settings (where the model may run) are configurable. Every workspace allows all inference geos and has `"global"` as its default, and the Claude Console displays both as read-only. Workspace geo is always `"us"`.

US-only inference is still possible, one request at a time: each Messages API request has to include `inference_geo: "us"`. A request without it falls back to `"global"` and may run in any available geography. The parameter requires a Claude 4.6 or later model, such as `claude-opus-5-6`; earlier models return a 400 error.